A legal operations manager at a mid-sized firm wants to check, without guessing, which client engagement is currently selected on a lawyer's machine. For the `matter-workspace` skill in Anthropic's claude-for-legal corporate-legal plugin, there is exactly one place to look: the `Active matter:` line under `## Matter workspaces` in the practice-level CLAUDE.md, the plugin's practice profile at `~/.claude/plugins/config/claude-for-legal/corporate-legal/CLAUDE.md`. The skill calls that line the "single source of truth," and it keeps no separate state file. Running `/corporate-legal:matter-workspace switch <slug>` edits the line to name the chosen matter. Running `/corporate-legal:matter-workspace none` detaches from any matter and sets the line to this value:

```
Active matter: none — practice-level context only
```